Developers planning an in-app assistant for buyers alongside an assistant for store operators can fork existing reference code and adapt it to their business. They should expect neither a hosted service nor a supported product, since what they get is a reference implementation. That code is Claude for commerce, an open-source blueprint from Anthropic, and it lives on GitHub at https://github.com/anthropics/commerce-agents, where the safety documentation and setup instructions are kept as well.